**Registering tools, resources and prompts in SDK v2**

Adding a tool, a resource or a prompt to a server built on v2 of the MCP (Model Context Protocol) TypeScript SDK cannot be done with the short v1 methods, because `server.tool(...)`, `server.resource(...)` and `server.prompt(...)` no longer exist in that version. Code carried over from v1 needs those calls rewritten. As the migration table in Anthropic's mcp-builder guide for SDK v2 shows, the methods to call are `registerTool`, `registerResource` and `registerPrompt`.